Someone checking which terms govern Anthropic's Zero Data Retention offering with customer-owned storage should start from the organization's agreement with Anthropic. Such an agreement can be the Commercial Terms of Service, the Service Specific Terms or the Internal use only terms. The offering made available under it is Enterprise Frontier Safeguards (EFS), meant for eligible organizations on Claude's most capable models, and its release status is beta.